# How to audit Messages API requests before switching to Claude Opus 5.6

Changing only the model ID to `claude-opus-5-6` can turn working requests into 400 errors. The steps below cover request fields that name other models or tools, along with settings that have to be removed.

1. **Review the fallback list.** Fallback models are a beta feature configured through `fallbacks` (`Fallbacks` in the C# and Go SDKs). For a Claude Opus 5.6 request, every entry has to be a permitted fallback model. Replace or remove any entry that is not.

2. **Look at which model serves as advisor.** With the advisor tool, also in beta, the API turns away any Sonnet model, any Haiku model and any Opus model released before Claude Opus 5. Swap in a supported advisor.

3. **Find code that reads advice text.** Advice from every supported advisor comes back encrypted. If the project is migrating from Claude Opus 4.8, Claude Opus 4.7, Claude Opus 4.6 or Claude Sonnet 5, update whatever logic inspects that text.

4. **Update the computer use declaration.** Replace an earlier tool version with `computer_toolset_20260801`. Projects starting from Claude Opus 5, 4.8, 4.7, 4.6, 4.5, 4.1 or Claude Sonnet 5 must also account for the toolset's changes to the agent loop.

5. **Strip sampling parameters and prefill.** Remove `temperature`, `top_p` and `top_k`, and confirm that the final item in `messages` is never a prefilled assistant turn.